**Design note: what PHP's `RefusalFallbackMiddleware` does and what our code must do**

Our research tool streams tool-using replies from Claude through the PHP SDK. The beta `RefusalFallbackMiddleware` retries a refused message on our listed models. It needs the beta namespace, which the PHP clients for Amazon Bedrock (`bedrock-mantle`) and Microsoft Foundry lack, so a move to either one means writing the retry ourselves.

*Handled by the middleware*

- **Resuming output.** Where the refusal permits, the fallback model carries on from the partial text. If the API turns down that form, the retry goes out one more time without the continuation.
- **Failed fallback requests.** During streaming, an entry whose request fails is passed over, and the credit token (the value from the refusal that accompanies a retry) goes to the following entry.
- **`fallback` blocks.** These mark handovers in a response. The middleware takes them out of the history before each request, so we save responses exactly as received.
- **Unanswered `tool_use` blocks** in a turn that has a `fallback` block, on streaming requests only.

*Handled by us*

- **The final refusal.** When all entries fail, the refusal arrives in our code, and the UI needs a message for it.
- **Remaining blocks from a handover turn.** PHP removes nothing further, so we omit thinking blocks, `connector_text`, and result-less `server_tool_use` blocks that precede the last `fallback` block, along with any `tool_use` there that it left. Python, TypeScript, and Ruby callers do all of this cleanup themselves.
- **Our replay script.** It uses a client with no middleware, which sends `fallback` blocks untouched. The API needs a `server-side-fallback` beta for those requests.